An IT administrator wants to see who has signed in to the finance team's crypto accounting system, while an analyst beside him wants staking income. The report catalog in the `tres-report-create` skill, part of the TRES Finance plugin for Claude Code, gives each report an `exportFormat` (the value passed to the export) and an `entitiesType` (its category).

For four reports the two values are identical: Historical Balance Format uses HISTORICAL_BALANCE, Staking Rewards & Positions uses STAKING_DATA, Audit Trail / Log uses AUDIT_LOG, and Login History uses LOGIN_HISTORY. The administrator needs LOGIN_HISTORY and the analyst STAKING_DATA.

Cost Basis Inventory differs. Its `exportFormat` is COST_BASIS_INVENTORY, its `entitiesType` is BALANCE, and it needs special handling: it is triggered through the `transaction` query with exactly one asset-class id in `children_Asset_AssetClass_In`. A missing id or several ids end in `status: ERROR`.